Loading the cobrowse script from Zoom's CDN and filling in the `app_key` claim of a JWT (JSON Web Token) both call for the same credential, while optional REST API calls use another one. For the Zoom Cobrowse SDK, the first credential is the SDK Key and the second is the API Key. In a token payload, the relevant line from the Zoom plugin's get-started guide holds the SDK Key, not the API Key:

```json
"app_key": "YOUR_SDK_KEY"
```